**Q: Can Claude Code look up claude.ai connectors for me? I tried in a local terminal session on my laptop and it had no tool for that.**

Two built-in tools cover this, but both exist in cloud sessions only, which is why your local session lacked them. `SearchMcpRegistry` takes a keyword and searches for claude.ai connectors that match it. `SuggestConnectors` builds on that search: it suggests connectors drawn from the results that `SearchMcpRegistry` returned. To use either one, run Claude Code in a cloud session and ask for the kind of connector you want. A related tool, `ListConnectors`, lists the claude.ai connectors you already have installed, and it is also limited to cloud sessions.